The infrastructure team at an insurance company has three engineers, and their lead wonders how they could offer Claude, Anthropic's family of AI models, to colleagues without building and running the underlying systems themselves. One route appears in Anthropic's financial services guide to building autonomous AI agents, which is to deploy Claude through Amazon Bedrock. The guide describes Bedrock as AWS's fully managed service that delivers enterprise-grade security, privacy and responsible AI capabilities. It makes two claims that bear on the lead's question. First, Bedrock eliminates the infrastructure complexity that typically slows innovation. Second, it does this while providing the governance controls and compliance frameworks that financial services require. Both statements are the guide's own description of the service.